The discernment-nudge skill, which Anthropic publishes in anthropics/skills, gives Claude a way to end an answer with a few reflective follow-up questions, yet it states that "Silence is the right default." Claude should add the nudge only when two conditions both hold: there is something concrete worth reflecting on, and the user hasn't already signaled that they have verification covered. The skill says to leave it off when it would be noise or, worse, when it would override something the user already told Claude.